**Sentry's Seer: an AI debugging agent built on Claude**

Sentry is a software monitoring platform. It ingests billions of events daily and gives development teams the context they need to debug production issues: stack traces, profiling data, trace connections, logs, spans and metrics. Anthropic's case study on the company lists it as a medium-sized software business located in North America.

That volume of context can itself be a burden. "Developers are often overwhelmed by the amount of context they need to reason through to debug a problem," said Indragie Karunaratne, Senior Director of Engineering, AI/ML at Sentry. Seer, Sentry's AI debugging agent, addresses that problem. At launch it used Claude to analyze this telemetry, identify root causes and suggest code fixes.

Sentry picked Claude for Seer after evaluating multiple AI models, and security weighed heavily in the choice. Running Claude through Vertex AI let Sentry minimize the data shared outside Google Cloud. In Karunaratne's words: "We were able to preserve data residency for our customers and avoid having to add a new subprocessor by using Claude through Vertex AI."

The case study describes different benefits at different levels of experience. Junior developers got support with complex issues that would typically require extensive system knowledge. Senior engineers received quick summaries, skipped hours of context review and applied their expertise to validating the analysis. Karunaratne explained the mechanism this way: "Seer leverages Claude's ability to quickly and accurately extract relevant patterns out of multimodal telemetry data."